Anika maintains a desktop client for the Model Context Protocol (MCP). Her code for displaying tool output has grown into a thicket of special cases for structured and unstructured results, and she is deciding whether to rewrite it this quarter.

One item in the MCP roadmap of 2026-11-16 bears on her timing. The "tool result shape" deliverable would redesign the `tools/call` interface, the one used to call a server's tools. It has two goals: resolve fidelity disparities among return types, and streamline how structured and unstructured output are handled.

The owner is the Core Primitives Working Group, which is forming during this roadmap period. Because the roadmap is not a firm commitment, the redesign could be delivered differently or deferred. Anika can plan her rewrite knowing this interface is slated for change, and she can join the group to bring her cases.